Some claims in a Clinical Trial Forecast report are pure judgement by the forecast itself, leaving nothing public to check. Others depend for their substance only on the person's request (`question.md`) or supplied background (`intake/`). Claims of either type are marked during claim extraction: the prompt for that step in Anthropic's Clinical Trial Forecast skill has Claude set the field `sponsor_only` to true.